**As a host admin, can I assume nothing new starts in a Claude Desktop SSH remote session unless a person types something?**

That assumption doesn't hold. While Claude Desktop is connected to the SSH host, it can start new work there with nobody at the device. An automatic message, one that no person sent, such as a message from another session, can start a Claude Code engine again. A message that was still waiting to be sent goes out at the next launch or reconnection.

If you set an unattended time limit on a Linux host (Claude Desktop 6.6395.0 or later on each device), it ends this work too, once no one has been connected for that long again. The count doesn't run during the connection.